Circleback's founders said that Claude offered large context windows, meaning it could take in a large amount of text at once, and superior instruction following. The Circleback team credited that instruction following with providing the precision their automated workflows required. They also found that Claude's context windows and consistent performance made it ideal for the core functionality of their meeting intelligence product. These assessments appear in Anthropic's case study, written when Circleback was using Claude Haiku 3.5 and Claude Sonnet 4.